**Q: My understanding is that call review in the Endgame plugin for Claude isn't limited to sales calls, and that it uses more than the transcript. Is that correct?**

That's correct on both counts. The `call-review` skill in the Endgame plugin for Claude covers seven kinds of calls, according to its marketplace listing: customer, prospect, partner, renewal, implementation, support and sales calls. A support call or an implementation call is therefore within its stated scope. For inputs, the listing names transcripts, recordings, summaries, CRM (customer relationship management) and account context, so the transcript is one of five. The skill is meant to be used when a user asks for a call review.